Shared state is a multi-agent coordination pattern with no central coordinator. In Anthropic's description from "Multi-agent coordination patterns" (April 10, 2026), agents operate autonomously, reading from and writing to a persistent shared database, file system or document. They check the store for relevant information, act on it and write their findings back. Work typically begins when an initialization step seeds the store with a question or dataset, and it ends when a termination condition is met.